**Hand-built HTTP requests and trace linking in PHP**

Teams that build their Claude API requests by hand in PHP, or that use some client other than the Anthropic SDK, don't have to give up linking API spans to their OpenTelemetry traces. The active span's trace context has to travel in the request headers. One line on the trace context propagator puts it there, given a `$headers` variable that holds the headers of the outgoing request:

```php
TraceContextPropagator::getInstance()->inject($headers);
```

The class is imported as `OpenTelemetry\API\Trace\Propagation\TraceContextPropagator`.